**Worked example: building a family cookbook with Claude**

Marta has already had Claude turn one handwritten recipe into a formatted card. Five more family recipes remain, in different formats, and she wants them to look like one collection.

**Refining the first card.** Since the others will copy it, she improves its design first. Claude can default to generic-looking output, so she writes, "Approach this as an experienced designer would," and then asks Claude to grade the result against quality criteria. Referencing a target, as in "make this look like work from a top design agency," is another way to raise the bar. It takes a few rounds in which she names what is missing and requests specific fixes.

**Uploading the rest.** She drags the five files into the chat box area together. Clicking the (+) button in the chat bar and browsing for them would also work.

**Asking for consistency.** Her prompt:

> I'm uploading five more family recipes. Format them to match this first one exactly—same layout, typography, color palette—so they feel like a cohesive collection. Create a table of contents page too.

Claude can take documents in different formats and apply one design, layout and structure across all of them. For any batch uploaded together, including product sheets or team profiles, the instruction "use the same template, typography, and color scheme across all of these" serves the same purpose.

**Choosing formats.** Marta requests a PDF for a printed copy. For cousins who want a link, she requests an HTML artifact, an interactive page built by Claude. Her Claude plan determines whether and how she can share it.